**We've run nightly summarization batches on Claude Sonnet 4.6 for a while. My teammate says the newer Sonnets must cost more. Should we expect a bigger bill if we switch?**

Per token, the newer models cost less. On the Message Batches API, Anthropic's asynchronous bulk endpoint for Messages requests, Claude Sonnet 4.6 is $1.50 per million tokens (MTok) of input and $7.50 / MTok of output. Claude Sonnet 5, Claude Sonnet 5.5 and Claude Sonnet 5.6 all carry one batch price: $1 / MTok in and $5 / MTok out.

For equal token counts that is a third less. A run with 4 million input tokens and 1 million output tokens costs $13.50 on Sonnet 4.6 and $9 on Sonnet 5.6.